**Briefing: the formats of Claude Community Events**

Claude Community Events are gatherings where people meet others who are building with Claude. They are hosted globally by Claude Community Ambassadors, the people who lead the Claude Community in their cities with support from Anthropic. The events listed on Anthropic's Claude Community page did not follow a single template, and the listing showed several distinct formats spread across a number of cities.

Barcelona appeared twice, once for a Claude Coworking Day and once for Claude & Coffee (Women in Tech) / Holiday Edition. Japan had three listings: a Claude Meetup in Kagoshima, a Claude Meetup in Sendai, and a Claude Demo Night in Fukuoka. India had two, namely a Claude Workshop in Bhopal titled "Claude AI for Creators and Filmmakers" and an event called Claude for Everyone in Bangalore. Halifax hosted a workshop named "Make More Time To Be Human Using Claude."

Taken together, the listing covered coworking sessions, meetups, a coffee gathering for women in tech, a demo night, workshops, and an event named for a general audience. Some titles pointed to a specific group, such as creators and filmmakers in Bhopal, while others, such as the two Claude Meetups, carried no theme in their names.

All of these sit within the wider Claude Community, which Anthropic describes as the place "where problem solvers think together" and where participants help each other and share solutions.